Automation is one of three ways of engaging with AI described in Claude Academy's course "AI Fluency: Framework & Foundations". It means that the AI completes specific tasks based on the person's instructions. The person states what should be done, and the AI carries out that task. The course lists it alongside Augmentation and Agency.